In AI Fluency for Scientists (beta) on Claude Academy, learners finish with three things they have built themselves. One is a workspace where Claude already knows their research, so they can stop explaining it. Another is an agent that finds new papers in their field and reports to them every week. The last is a five-task benchmark showing whether a new model is better at their work.